**Two ways to put an Azure key to use on Claude Platform**

Getting a customer-managed encryption key (CMEK) from Azure Key Vault into service on Claude Platform takes two moves: register it with the organization, then attach it to a workspace. For a scripted process, use the Admin API. To do it by hand, open the Claude Console's Data retention page, choosing **Organization** in the top dropdown when the key settings are missing, and work under the heading **Encryption keys**.